**Do MCP tunnels qualify for zero data retention?**

*Traffic through the tunnel is encrypted and Cloudflare can't read it, so I figured the feature must be ZDR eligible. Correct?*

That inference doesn't hold. MCP tunnels on Claude Platform, which connect a workspace to private Model Context Protocol (MCP) servers, are not eligible for zero data retention (ZDR). They are a research preview, and their security model is where the data-flow boundary and subprocessor details are described.

You're right that Cloudflare, which provides the outbound transport, cannot read MCP request or response payloads. It acts as a subprocessor for the preview and receives connection metadata: the egress IP address of the host running cloudflared (Cloudflare's tunnel connector), a host fingerprint, connection timing and byte volume, and your tunnel's assigned `*.tunnel.anthropic.com` subdomain.